**Q: MCP `skills/get` called with a URI my server doesn't have. Empty result or error?**

Return an error. SEP-2640, the Skills Extension for the Model Context Protocol (created 2026-04-23), says that a server MUST answer with error code `-32602` (Invalid params) when the URI passed to `skills/get` does not identify a skill that it serves. `skills/get` is the method that returns one skill's entry, given the URI of that skill's `SKILL.md`.

The code is not special to skills. It is the same one that `resources/read` uses for unknown resources, so a client sees `-32602` in both cases. Absence from your `skills/list` result is not a reason to send this error: the test is whether the server serves the skill, and a served but unlisted skill still gets a normal answer.